**Q: I set `"disableAllHooks": true` in my Claude Code user settings, yet hooks still run in one repo. Shouldn't `true` anywhere win?**

It doesn't work that way. Claude Code reads whichever value is left after settings precedence applies, and for this setting a project's value overrides your user value. If the repo's `.claude/settings.json` contains the following, it overrides the `true` in your user settings:

```json
{
  "disableAllHooks": false
}
```

Check that file first. To turn hooks off for a single run whatever the project says, pass `--settings '{"disableAllHooks": true}'`, which takes precedence over project and local settings. Hooks that an administrator configured through managed policy settings are a separate case: only `disableAllHooks` at the managed settings level disables them.